One remedy, looking up the originating chat through Get chat messages, covers every 404 that Anthropic's Compliance API returns for a generated file or artifact version. The messages, by endpoint, are:

- Either artifact endpoint: `Artifact version not found`
- Generated-file content endpoint: `Generated file content not found` or `File content not found`
- Generated-file metadata endpoint: `Generated file not found`
- Either generated-file endpoint: `File not found` or `Chat conversation not found`

All of them carry the type `not_found_error`.